A junior associate is tempted to paste the cases from a trademark triage memo straight into advice for a client who sells in several US regions. The memo, generated with the infringement-triage skill in the ip-legal plugin of Anthropic's claude-for-legal repository, closes with a "Citation verification" notice that tells him to stop and check first.

It states that every case, statute, registration number, claim quote and exhibit cited in the memo must be verified against the authoritative source before anyone relies on it. It also says to confirm the current controlling authority, and gives the reason: jurisdictional tests vary by circuit and change over time. In practice, the associate checks each citation, registration number and quotation against its authoritative origin, then confirms that the test applied is still the controlling one in the circuit that matters for the client.